**`session_store` in `ClaudeAgentOptions`**

`session_store` is the field of `ClaudeAgentOptions` in the Python Claude Agent SDK that makes `query()` run against a session store. Its value is a `SessionStore`, an adapter with async `append` and `load` methods that mirrors transcripts to your own backend. The TypeScript SDK's `startup()` function also accepts a store, but it has no Python equivalent. Here `store` is an instance of your adapter:

```python
options = ClaudeAgentOptions(session_store=store)
```